**Briefing: How WisdomAI Handles Context, Corrections and Deployment**

This briefing covers what the Claude marketplace listing for the WisdomAI plugin says about its operation. The statements are the listing's own claims. "Harness" is the listing's term for WisdomAI, the part that applies data access and definitions while a question is being answered.

**Where context comes from.** Business context is said to strengthen continuously. WisdomAI learns from six kinds of material: documents, query logs, catalogs, semantic layers, dbt and BI metadata.

**How gaps are handled.** WisdomAI proactively identifies where it lacked sufficient context. Proposed changes are then routed through expert review and versioning. The stated result is that corrections "become governed organizational knowledge rather than one-time fixes buried in individual conversations."

**What happens to each question.** At runtime the harness picks the right context for the question and enforces row- and column-level security for whoever is asking. It also optimizes execution for the underlying platform, verifies the results, and repairs queries that fail.

**Where it runs.** WisdomAI is described as working across data platforms, sources and deployment environments. One of those options is fully on-premises, for regulated data that cannot leave the customer's environment. Three things stay behind the customer's firewall: the harness, the context and query execution. Only the answer crosses.

Context therefore appears in each part of the description. It is learned from existing material, corrected under expert review with versioning, selected for each question at runtime, and kept behind the firewall together with the harness and query execution.